**Walkthrough: an Argo CD MCP tunnel install whose CA came from setup**

Suppose a Claude Enterprise MCP tunnel install is managed by Argo CD under the name `mcp-tunnel`, its `tunnel.id` names the wrong tunnel, and the setup component created its certificate authority (CA). The install's connect token is already on the correct tunnel's page, but the CA fingerprint is not. For a research preview tunnel, the steps below need release 3.0.0 or later.

Start with Argo CD itself. Automated sync ships every edit at once, so switch it off before changing anything. Note what `setup.skip` is set to, then make it `false`. Only now edit `tunnel.id` to the value that an Owner reads from the correct tunnel's page, and leave the change unsynced.

The connect token needs no work in this case. The CA does, and a setup-created CA has two requirements on the correct tunnel:

- **Room under the tunnel maximums.** The Owner opens **Certificates** and counts the other CAs that aren't revoked. With two of them present, an unused certificate on that tunnel is revoked first.
- **A setup token.** The Owner provides it for the correct tunnel.

Argo CD has no instructions of its own for storing that token, so the Helm commands apply. They remove any earlier `tunnel-setup` Secret and then prompt for the token:

```bash
kubectl -n mcp-tunnel delete secret tunnel-setup --ignore-not-found
(
  printf 'Setup token: '; read -rs TOKEN; echo
  [ -n "$TOKEN" ] && printf %s "$TOKEN" |
    kubectl -n mcp-tunnel create secret generic tunnel-setup \
      --from-file=setup-token=/dev/stdin
)
```

Paste the token at the prompt. The line `secret/tunnel-setup created` confirms the result, and the install is ready for the deployment stage.